**Finding API usage and billing**

Nadia's startup calls the Claude API from its app. At month's end her co-founder asks how much the app has used and where the bill is handled. Nadia opens claude.ai out of habit and finds herself looking at her chats.

The place she wants is Claude Platform, at platform.claude.com. Claude Platform is where developers manage their API access, usage, and billing, so it answers both of her co-founder's questions and is also where she manages the team's access to the API. The claude.ai site has a different role: starting a chat and getting back to earlier chats. For questions about how to call the API, she turns to the Claude API documentation, which holds the API reference, model guides, and prompt engineering material.